The Make plugin for Claude lists 24 tools on its Claude marketplace page. They cover five kinds of Make objects: scenarios, with ten tools; connections, with two; data stores, with five; data store records, with five; and teams, with two. Each tool name begins with the object type, as in `scenarios_list`, `data-stores_get` or `teams_list`.